**Can you explain the redelivery policy for Inference hooks? I'm assuming exponential backoff with several attempts and a fresh signature each time.**

It's much narrower than that. With Inference hooks (Claude Enterprise only), Anthropic retries a request to your AI security server, the HTTPS service that returns verdicts, exactly once. The retry happens after a 100ms delay, and only when the connection attempt itself failed.

The second attempt gets no new timeout; it spends what remains of the same budget. It also carries the same `webhook-id` header and the same signature as the first attempt, which makes `webhook-id` usable as an idempotency key. As soon as your server has responded, whatever the response was, the exchange is never retried.